**Customer is leaving EFS on Bedrock. Disable the enrollment and leave the app alone?**

Change the app first. Whether the end customer chooses to leave Enterprise Frontier Safeguards (EFS) or loses approval, the platform starts by sending their Amazon Bedrock requests with no project named. Then it disables the project's enrollment:

```bash
aws bedrock put-trusted-access-program-project-enrollment \
  --program-identifier anthropic-efs \
  --project-identifier "$PROJECT_ID" \
  --opt-in disabled \
  --region us-east-1
```

Any request that keeps naming the project afterward can fail with a 400 error. Note what changes for the customer's data too: with EFS off, their retained requests are stored and reviewed by Amazon.